# Runbook: recovering MCP webhook delivery after an outage

This runbook covers webhook subscriptions under SEP-3415, the MCP Events Extension proposal (created 2026-10-05, status Final). Recovery generally goes through one action, which is calling `events/subscribe` again with the same subscription key and the last persisted `cursor`, the opaque position up to which events are settled.

**The callback endpoint was down.** Repeated failures may have led the server to suspend delivery, which appears as `active: false` in `deliveryStatus`. Once the endpoint is healthy, refresh. The server reads a successful refresh as proof that the client is alive, sets `active` to `true` and resumes retrying pending events.

**The MCP server restarted.** The effect depends on the lifetimes it grants, since the time to live (TTL) is the server's control over its own resources. A server that wants refresh-driven cleanup grants short TTLs and can hold subscriptions as in-memory soft state, so a restart can lose them until the next refresh. A server that grants long TTLs should store state durably enough to honor them. The supplied cursor counts as the client's last persisted position, and delivery starts or restarts there after a lapse or a restart. Replay applies to event types backed by a durable upstream, while emit-only event types lose events from the gap.

**It is unclear whether anything broke.** Refresh anyway. On a live subscription, a cursor at or behind the in-flight position is a no-op. The server does not store the value beyond initiating delivery, so the client must keep its own copy.

**The subscription has no expiry.** Correctness does not depend on refreshes, but clients SHOULD still call `events/subscribe` occasionally. The refresh moves the cursor forward in quiet periods, exposes `deliveryStatus` and reactivates suspended delivery. An occasional `events/list` bounds how long a descriptor change stays unnoticed.